Marta, an in-house lawyer at a logistics company, has been handed a list of software tools and asked how risky each one is under European AI rules. She worries that she will label a tool "low risk" before noticing it belongs somewhere more serious.

The `/ai-inventory` skill in the ai-governance-legal plugin (GitHub repository anthropics/claude-for-legal) handles this in Step 2 of its classification walk-through. It asks what the system does and whether the use case falls into a regulated category, then checks the EU AI Act tiers in a fixed order: A. Article 5 prohibited practices, B. Annex III high-risk areas, C. general-purpose AI (GPAI), D. limited risk, and E. minimal risk, which is everything else. Because the prohibited check comes first, a banned use is caught before any lighter tier is considered.